**Subscribing to an MCP event in Claude Code**

An MCP event subscription makes Claude start working when a connected Model Context Protocol server sends an event. With MCP events turned on (public beta, Claude Code v2.1.345 or later), you create one in conversation:

1. Ask Claude which MCP events it can subscribe to.
2. Name the one you want:

   ```
   Subscribe to build.finished for the main branch
   ```
3. Approve the permission prompt.

Choose events only from servers you trust, since event text can carry prompt injection.